**Q: Can Claude Managed Agents handle a really big job, like going through a few hundred documents?**

Yes. On October 9, 2026, Anthropic announced that Claude Managed Agents supports dynamic workflows, a beta feature aimed at large jobs. Dynamic workflows let an agent take on work that comes in many pieces, and Anthropic's own example is a review of hundreds of documents. For a job of that kind, the agent writes a program that dispatches many agents in phases and merges their results. The feature was announced as a beta on the Claude Platform.